# Three Ways to Fix the Shape of a Claude Response, Compared

Defining what a response looks like removes tokens that the Claude model would otherwise spend working up to its answer. The Claude API offers three routes.

**Describe the shape in the prompt.** Say what the output should contain, and include an example where possible. Order it so that the part the user acts on arrives first and the early tokens are useful. A parts-lookup assistant might be given:

```text
Reply in this form:
Part: <part number>
Fits: <compatible units>
Note: <one sentence, only if needed>
```

**Enforce it with structured outputs.** This feature holds the response to a schema. Prefer it to free text when the answer would otherwise carry a preamble or need parsing. It brings a delay of its own, since a new or changed schema pays a one-time wait for compilation.

**Make the answer a tool call.** In an agent, define a tool that the model calls to submit its final answer, and let that tool's schema be the output. This is the tightest shape available to an agent.

Two checks follow. First, a shape can cut content that the task depends on, so validate it on an eval, a scored set of representative tasks. Second, in a multi-turn agent, shorter replies alter what the user reads, and the user's next message may differ as a result. A customer who gets only a part number, for example, might come back to ask about fit. Measure this on an eval whose user turns respond to the agent's replies.